`fx_spot_price` and `fx_forward_price` make up the FX Pricing category (`~~fx-pricing`) on LSEG's LFA MCP Server. The first prices ISO currency pairs at spot and returns mid, bid and ask rates. The second prices foreign exchange forwards at specific tenors or dates and returns forward points, outright rates and carry. A third tool, `fx_forward_curve`, sits in its own category, `~~fx-curves`: it lists FX forward point curves and then calculates forward points across all standard tenors.